**Q: What entry do I add to `predefined_agents` for an advisor model in Claude Managed Agents?**

None, because the advisor isn't a list entry. It's a setting of its own in the `multiagent` block:

```json
{
  "multiagent": {
    "type": "multiagent_20261001",
    "advisor": { "type": "enabled", "model": "<model id>" }
  }
}
```

Replace `<model id>` with the model that should advise. This gives the session's primary thread, where the agent that the session runs works, an advisor to consult mid-turn for guidance such as planning an approach or reviewing work. The agent keeps doing the work itself. Only the primary thread can consult the advisor, and consultations are billed at the advisor model's rates. Managed Agents is in beta; on Amazon Bedrock, neither advisor models nor the `multiagent_20261001` type is available.